How can a museum's guide app keep its huge exhibit catalogue cached for a whole visit, when the chat gets summarized several times along the way? The catalogue sits in the system prompt and never changes.

The app uses threshold compaction on the Claude Messages API, a beta feature (header `compact-2026-01-12`) that summarizes older context at a token trigger. For the best cache hit rate, end the system prompt with its own prompt caching breakpoint:

```json
"system": [
  {
    "type": "text",
    "text": "[exhibit catalogue]",
    "cache_control": { "type": "ephemeral" }
  }
]
```

That breakpoint gives the system prompt a cache entry separate from the conversation. At each compaction, the catalogue's entry is still valid and is read from cache, and the only new entry written is the summary. This holds over multiple compactions. Without the breakpoint, each compaction would force the catalogue to be re-cached.